A yoga studio's front-desk manager, Devon, posts short class videos on Facebook and Instagram without paying to promote them. He wants to know how many plays they get, he needs to hide a spam comment on the Facebook Page, and he has a story ready for Instagram.

Two skills in the Windsor.ai for Local Business plugin, listed in the Claude marketplace, cover this. `facebook-organic` handles organic Facebook Pages through Windsor.ai: Page and post insights (views, reach, engagement, reactions, follows, video and Reels plays), plus replying to, hiding or unhiding comments. `instagram` handles organic Instagram: account and post insights, comments, and publishing image, carousel, Reel and story posts. Devon's Facebook play counts and the spam comment belong to `facebook-organic`, and his story goes through `instagram`.